**Q: I pushed a sandboxing policy to a test laptop. Is there a quick way to tell whether Claude Code actually picked it up?**

Yes. Start Claude Code on that laptop and type this at the prompt:

```
/status
```

Find the line labeled `Setting sources`. If your managed Bash sandboxing policy loaded, the line includes `Enterprise managed settings`. Managed settings are how an organization requires Bash sandboxing on its computers, so that entry is the one to look for. Run this check first on each platform's test computer, before you move on to confirming that the sandbox blocks a write outside the project.